`pdf/forms.md` is an example of an Agent Skill instruction file that references a bundled executable script. For a PDF with fillable form fields, it tells Claude to run this command from the instruction file's own directory:

```bash
python ./extract_fields.py <input.pdf> <fields.json>
```

The path `./extract_fields.py` refers to `pdf/extract_fields.py`, a Python script that extracts form fields from a PDF and stores them as JSON. Claude can run the script without loading its contents into context.